**Choosing a network policy for a Claude Managed Agents environment**

No Managed Agents session can be created without an `environment_id`, so each session is tied to an environment, and the environment's network policy decides what the container can reach. The choice also affects `web_search` and `web_fetch`, two tools that execute on Anthropic's servers.

**Choose `unrestricted` when the container should have open outbound access.** Egress is full except for a general safety blocklist. The environment places no limit on `web_search` or `web_fetch`.

**Choose `limited` when access should be granted item by item.** Everything is denied at the start, and access is added through `allowed_hosts`, `allow_package_managers` and `allow_mcp_servers`. Two consequences deserve attention before choosing it:

- The web tools depend on `allowed_hosts` alone among those three fields. Neither `allow_package_managers` nor `allow_mcp_servers` contributes hosts to `web_search` or `web_fetch`. With no hosts listed, no fetch returns a page and no search returns a result.
- The list is shared. A host listed for the benefit of the web tools becomes reachable from the sandbox container as well.

**For self-hosted environments,** where tools execute in the developer's own infrastructure, the environment does not limit `web_search` or `web_fetch` either.

One policy need not cover every workload. Environments are reusable templates for containers in Anthropic's infrastructure, with Anthropic handling scaling, container lifecycle and work orchestration. A team can therefore keep separate environments per use case, such as one for data visualization and one for web development, each with its own package set and policy.